**Q: I'm printing every message my Claude Agent SDK loop gets back from `query()`, but I can't find my CLAUDE.md content or hook output anywhere. Is Claude even getting it?**

It may well be; you're looking in the wrong place. Claude Code adds that kind of context as system reminders, which are messages it inserts into the conversation during a session. The Agent SDK message stream leaves system reminders out, so the messages your code receives never show everything Claude saw.

To check them, log the requests that Claude Code sends. There are two ways: turn on raw request logging by setting `OTEL_LOG_RAW_API_BODIES` to `file:<dir>`, or point `ANTHROPIC_BASE_URL` at a gateway you control that records request bodies.